**Changing what Claude reads first**

Aisha is building an internal release helper around the Claude Code CLI. She wants a standing instruction about response format in place ahead of every conversation. At the moment her wrapper script glues that sentence onto the front of each user message.

The place for it is the system prompt: the instructions Claude reads ahead of your conversation on every request. It covers how Claude uses tools, behaves safely, and formats its responses. It is also the first layer of the prompt cache.

Claude Code offers two flags:

- `--append-system-prompt` adds to the system prompt.
- `--system-prompt` replaces it.

Because Aisha only wants one extra formatting instruction and wants to keep the existing guidance on tools and safety, `--append-system-prompt` is her choice. She would use `--system-prompt` only to swap out the whole thing.